Speed and depth of judgment can come from different models on Claude Platform. A developer who wants a faster model to carry out a task, but also wants a higher-intelligence model to weigh in on strategy partway through generation, can pair the two. The faster model is called the executor, the model giving strategic guidance is called the advisor, and the feature that joins them is the advisor tool.